Where a Claude Managed Agents session runs, and which model it uses, affect whether the agent can be set to continue during tool calls. If the session is on Amazon Bedrock or on a self-hosted Claude Managed Agents server, or if its model lacks support, don't enable the `async_tools` field that requests this behavior. Take care with the word "self-hosted": the restriction names the self-hosted server, and a self-hosted sandbox is not the same thing.